**Q: Which Zoom scope lets me set the global dial-in URL for a TSP user?**

The endpoint is named "Set global dial-in URL for a TSP user", and the partner-built Zoom plugin for Claude lists three scopes for it in its granular OAuth scopes reference (`skills/oauth/references/granular-scopes.md` in anthropics/knowledge-work-plugins):

```
tsp:update:tsp_settings
tsp:update:tsp_settings:admin
tsp:update:tsp_settings:master
```

The action in the name is `update`, and the resource is `tsp_settings`. That makes it distinct from `tsp:update:tsp_account`, which the same reference assigns to the endpoint "Update a TSP account".